**`set_permission_mode("auto")` and `setPermissionMode("auto")` to restore auto mode**

`set_permission_mode("auto")` in Python and `setPermissionMode("auto")` in TypeScript put a Claude Agent SDK session back into auto mode, the permission mode where a classifier model reviews actions. A session falls to `default` mode when switched to an unsupported model (Claude Code v2.1.299 or later). The order of recovery matters: switch to a model auto mode supports first, and make the call afterward.

```python
set_permission_mode("auto")
```

```typescript
setPermissionMode("auto")
```